A Claude Enterprise request that lists plugin marketplaces can go out without any beta header, provided that it sends `anthropic-version` (for example `anthropic-version: 2026-10-21`). Without the beta header, the version header is mandatory. The beta header in question is `anthropic-beta: ce-plugins-2026-09-01`, which the Plugins API endpoint `GET /v1/organizations/plugin_marketplaces` allows on a request while never demanding it.